**Two issuer addresses that look the same**

The address of her identity provider was copied from a browser bar when a developer set up keyless Claude API access for a wedding-planning app. Every login now fails with `401 authentication_error`, though the address looks right at a glance.

Workload Identity Federation requires the JWT's `iss` claim to equal the `issuer_url` registered with Anthropic exactly. `https://idp.example.com` and `https://idp.example.com/` are different strings, and a different scheme is a mismatch too. This command prints the claim from the token:

```bash
jq -rR 'split(".")[1] | gsub("-";"+") | gsub("_";"/") | @base64d | fromjson | .iss' <<< "$JWT"
```

She compares the output byte for byte with the registered value, paying attention to the scheme and any trailing slash, and makes the two identical. The response message says only `Authentication failed`, as it does for other assertion denials.